**Q: Let me check that I read the Zoom plugin's high-volume design correctly. Incoming webhooks get their signatures checked, then queued, and only afterwards update meeting state, with recovery as its own part?**

That's correct. In the High-Volume Meeting Platform use case of the Zoom plugin (partner-built, in Anthropic's knowledge-work-plugins repository), webhook ingress runs through Signature Verification, then a Durable Queue, then Projection Workers, and ends in the Meeting State Store. Recovery is a separate part of the architecture with three components: Retry Workers, a Reconciliation Poller and DLQ Replay, where DLQ stands for dead-letter queue. The poller runs on a schedule and repairs the projection when lifecycle events are missing, and DLQ replay is part of the fallback for a webhook processor outage.